An engineer who maintains an editor plugin refetches the server's template menu every thirty seconds, because teammates add templates during the day and the menu goes stale. The Model Context Protocol (MCP), version 2026-07-28, has an optional `listChanged` flow for prompts (server-defined templates) that can replace the timer.

The plugin, as the MCP client, sends `subscriptions/listen` with `promptsListChanged: true`, and the server confirms with `notifications/subscriptions/acknowledged`. Later, when the available prompts change, the server sends this notification:

```json
{
  "jsonrpc": "2.0",
  "method": "notifications/prompts/list_changed",
  "params": {
    "_meta": {
      "io.modelcontextprotocol/subscriptionId": "listen-1"
    }
  }
}
```

The client responds by calling `prompts/list` again to receive the updated prompts. The flow depends on the server: one that declared `listChanged` in its `prompts` capability SHOULD send the notification to clients that opened such a stream.